# Architecture decision record: who owns thread recovery in each service

**Context.** Three of our services call the Claude Messages API in long loops: one in Go, one in Java and one in Rust. We are adopting message threads (beta), which let the API keep a conversation briefly so each request uploads only new messages. A thread is best-effort, so some code must resend the conversation when it cannot be continued.

**Decision.** Go and Java use Anthropic's SDK thread helper rather than setting `thread` themselves. The helper supplies the beta header, creates the thread on turn one, keeps `system` and `tools` off continue requests, and holds the full conversation in memory. On `thread_not_found`, `thread_already_continued` or `thread_continue_in_flight`, it replays that conversation once.

Rust writes this logic itself. The Rust SDK accepts the `thread` request parameter but ships no helper.

**Prerequisites.** The helper, the `thread` parameter and the tool runner's `thread` option all arrive together at these minimum releases, and older releases have none of them:

| SDK | Minimum release |
| --- | --- |
| Go `github.com/anthropics/anthropic-sdk-go/v2` | v2.2.0 |
| Java | 3.2.0 |
| Python `anthropic` | 2.2.0 |
| Ruby | 2.2.0 |
| TypeScript `@anthropic-ai/sdk` | 1.2.0 |
| PHP | 1.2.0 |
| C# `Anthropic` | 13.2.0 |

The rows for languages we do not run yet are recorded for future services.

**Consequences.** The helper's in-memory history disappears with the process. The Java service resumes conversations after deployments, so it keeps writing every message to its own store. The Go service's conversations end with each job, and the helper's memory is enough for it.